**`claude --version` in Claude Code**

`claude --version` prints the version of Claude Code installed on your machine:

```
claude --version
```

That number is useful alongside the Claude Code changelog, which records new features, improvements and bug fixes version by version. For instance, the changelog has an entry for 2.1.361, dated January 6, 2027, so the command's output shows whether that release is the one you are running.